**Instructions with more weight than CLAUDE.md, rules, skills, subagents or hooks**

Placement in the system prompt gives an instruction more pull: Anthropic says one Claude Code method outweighs CLAUDE.md, rules, skills, subagents and hooks in instruction-following for that reason, and it urges judicious use. The instructions arrive at the start of each session, are untouched by compaction, and get cached once the session's first request is made. They are stored as files in `.claude/output-styles/` and are known as output styles, covered in "Steering Claude Code" on June 18, 2026.